**Q: I know prepending to the system prompt hurts caching, but appending a line at the end should be safe for a long Claude conversation, shouldn't it?**

Appending broke the cache just as completely. In Anthropic's October 2026 Messages API test on Claude Fable 5.1, Claude Opus 5.5, Claude Sonnet 5.5, and Claude Haiku 5.5, a cached conversation held about 101,000 tokens, 20,000 of them the system prompt. It used the 5-minute cache, a breakpoint on the system prompt, automatic caching, adaptive thinking, and no tools. Adding 25 tokens to the system prompt, whether at the front or the end, read nothing from the cache and wrote all 101,000 tokens. Sent as a mid-conversation system message, 25 tokens caused a write of only the new text.